A platform engineer at a retail chain has been told to try AI help on the company's old codebase. The estate is large, and she wants to know how to set things up and whether to run everything at once.

The Code Modernization plugin requires Claude Code. With Claude Code in place, she installs the plugin from Anthropic's marketplace:

```
/plugin install code-modernization@claude-plugins-official
```

Running it across everything is the wrong first move. The plugin's README warns that some steps start many agents at once, so a large system means real usage. Its advice is to begin with one module or one unit as a pilot, not the whole estate. She would pick a single module, take it through the steps, and look at the results before widening the scope.